**Shortening old user content under adaptive thinking**

A developer who cuts part of an old user message should know one result from November 9, 2026. Anthropic dropped a text block from a previous user turn in an uncompacted conversation on the Claude API, and both Claude Fable 5.2 and Claude Opus 5.5 responded with a 400 error. Each model had a single conversation of that kind, run with adaptive thinking, `high` effort, and no caching. The setting for thinking-block prefix checks, `prefix_mismatch_behavior`, was `"error"`.